Ten groups cover everything a law school clinic can adjust in its saved configuration for Anthropic's legal-clinic plugin. Clinic profile, Jurisdiction and Supervision style come first, followed by Practice-area templates, Semester and Output safeguards, and then Seed documents, Outputs, Workflow and Integrations. A user sees this grouping, with current values summarized in a line apiece, after running `/legal-clinic:customize`, the skill in anthropics/claude-for-legal for changing one item without repeating setup.